A systems administrator at a retail chain keeps an inventory of every integration connected to Claude, with the exact names of the operations each one exposes. The HR team has asked to add the connector for its workforce system, and she needs to fill in that row of her list.

The connector is UKG Bryte, the Claude marketplace plugin that brings UKG HR and workforce data into Claude. It provides three tools, meaning named operations that the plugin makes available in Claude:

- `run_read_tool`
- `run_write_tool`
- `search_tool`

Beside those names she can record what the plugin does overall. UKG Bryte reads people data and time-off data from UKG, and its write capability is submitting time-off requests, only after the user confirms the details. She can also note that UKG Bryte is in Beta Early Access.